Roughly 13 pages holding 5-7K words, 7-8 charts and 6-8 tables are the target for pages 18-30 of the final equity research report. The stretch after that, pages 31-40, is shorter at around 10 pages with 3-4K words, 5-6 charts and 4-5 tables. According to the Task 5 workflow of the initiating-coverage skill in Anthropic's financial-services repository, the first set of figures is the output of Phase C (Financial Analysis) and the second is the output of Phase D (Valuation Analysis).